**Our older EFS bucket has roles like `anthropic-efs-ingest` and gets refused for transcripts. Can I rerun the setup file to upgrade it?**

No. In Enterprise Frontier Safeguards (EFS, in beta), an Amazon S3 bucket with fixed role names such as `anthropic-efs-ingest` cannot receive Transcripts and Safety Cases. Retrying changes nothing, and you shouldn't update that bucket's setup with the setup file. Move to a new bucket instead, and choose it under both **Sealed Safety Data storage** and **Safety Case and Transcript storage** before saving the workspace. On Claude Platform on AWS, talk to your Anthropic account team before taking any other step. Buckets able to receive these files have role names beginning with `anthropic-efs-<RoleDigest>-`.